**Getting an endpoint ID and signing secret from Python**

Before a receiver can verify Anthropic's organization events, it needs a signing secret, and that secret arrives with the endpoint's creation response as `signing_secret`, next to fields such as `id`. With organization webhooks (Claude API, beta), the Python SDK method that produces this response is `client.beta.organization.webhooks.create()`. This example subscribes to events for customer-managed encryption keys failing and recovering:

```python
client = anthropic.Anthropic()

endpoint = client.beta.organization.webhooks.create(
    url="https://example.com/anthropic-webhooks",
    name="Encryption key status",
    enabled_events=[
        "external_key.failed",
        "external_key.recovered",
    ],
)

print(endpoint.id)
```

List other event types in `enabled_events` to receive those instead.